"We never ran Helm ourselves, so which instructions apply to us?" The question comes from a seed catalog retailer whose link between Claude and its inventory tools is deployed by Argo CD on one cluster and by `kubectl apply` on another.

Both installs of this Claude Enterprise MCP tunnel follow the Helm removal instructions wherever their tool has none of its own. The same holds for Kustomize. When stopping the tunnel stack, they leave out `helm uninstall` and the `&&` that precedes it:

```bash
kubectl -n mcp-tunnel scale deployment/mcp-tunnel --replicas=0
kubectl -n mcp-tunnel wait --for=delete pod --timeout=330s \
  -l app.kubernetes.io/instance=mcp-tunnel,app.kubernetes.io/component=gateway
```

The Argo CD cluster has one extra requirement: turn off automated sync first, before scaling down. After the pods are gone, the retailer deletes the install's Application on Argo CD, and the manifests' resources on the `kubectl apply` cluster.